**`claude plugin eval`**

`claude plugin eval` is a Claude Code command, run in the shell, that executes the eval cases a plugin author has written. A plugin is a directory of skills, agents, hooks, and MCP servers loaded as one unit, and the evals check how reliably it guides Claude's behavior. The command runs the test cases both with and without the plugin and scores the difference between the two.

```bash
claude plugin eval
```